**Where an agency controls sign-in and organization placement for Claude for Government**

An agency that needs to verify its domains, hook up single sign-on and SCIM, or control which organization a person belongs to does all of that in one place in Claude for Government. The work belongs to tenant administrators, and whatever they set applies to all organizations in the tenant, so it is done a single time. Placement into organizations is handled by routing rules written there. The page that holds these settings is called Identity and access.